# How to install and personalize Anthropic's HR Plugin

The HR Plugin lives in the `human-resources` folder of Anthropic's `anthropics/knowledge-work-plugins` repository on GitHub. It is a people operations plugin that assists with recruiting, onboarding, performance management, policy guidance and compensation analysis. Its main target is Cowork, Anthropic's agentic desktop application, and it runs in Claude Code as well.

**Step 1: Install.** Add the marketplace first, then install the plugin from it.

```bash
claude plugin marketplace add anthropics/knowledge-work-plugins
claude plugin install human-resources@knowledge-work-plugins
```

**Step 2: Write a settings file.** Personalization goes in a file named `settings.local.json`. The template holds three top-level company fields (`company`, `headquarters` and `employeeCount`) and two nested objects, one for benefits and one for compensation.

```json
{
  "company": "Your Company",
  "headquarters": "City, State",
  "employeeCount": 500,
  "benefits": {
    "healthInsurance": "Provider Name",
    "pto": "Unlimited / X days",
    "parentalLeave": "X weeks"
  },
  "compensation": {
    "currency": "USD",
    "equityType": "RSU / Options",
    "vestingSchedule": "4 years, 1 year cliff"
  }
}
```

Replace the placeholder values with your own company's details.

**Step 3: Save it in the right place.** The location depends on where you run the plugin.

- In Cowork, put the file in any folder that you have shared with Cowork through the folder picker. The plugin locates it automatically.
- In Claude Code, save it at `human-resources/.claude/settings.local.json`.

Steps 2 and 3 can be skipped. When no settings are configured, the HR Plugin asks you for this information interactively.